**Cowork plugins and cross-functional expertise**

Plugins in Anthropic's Cowork bundle skills, connectors, slash commands, and sub-agents, and Anthropic says their effect grows as a team builds and shares them: Claude becomes a cross-functional expert. The rich context the team shares gets baked into every relevant interaction. In Anthropic's words, this means "leaders and admins can spend less time enforcing processes and more time improving them."